After a colleague used last year's manifold model as the starting point for a new quote, a document control lead asks how anyone would know the original was left alone.

In the Claude for Manufacturing plugin, the sequence for adapting a prior model (`adapt-prior-model.md`) checks this with two read-only calls. The user opens the prior model in Fusion, since opening it from the hub by script is not verified. The first call reads the open document's name, document reference, version number and unsaved changes. The work is then done in a copy saved under a new name. After the run, the prior model's version is read again to confirm that it did not move, and a moved version stops the run. The sequence has not been run through the connector in the repository.